Before re-running saved conversations, the developer of a smart-home agent on Claude Haiku 5.5 unplugs the test lamps so that nothing switches on. She forgets that the agent also connects to an MCP server.

Her precaution covers the wrong risk. She is replaying captured Messages API requests to see whether history edits break preserved thinking, the check that binds each `thinking` block to the conversation before it. A replay does not run the application's own tools, because the capture already contains their results. Server-side tools behave differently: web search, code execution and MCP connectors run again on the API side if the model calls them. Every replayed request is also billed. `drop_block_probe.py` blocks tool calls by setting `tool_choice` to `none` on each request that declares tools, and a hand-written replay needs the same setting.